Tomás has joined an Agent Battle session, the workshop in anthropics/cwc-workshops where a Claude Managed Agents agent plays Minecraft for diamonds. He wonders whether his agent can be given reference knowledge about the game, and how that differs from the connection that controls his bot.

The event server hosts two kinds of MCP endpoint, each a server whose tools an agent can call:

- `/wiki/mcp` is a Minecraft-wiki MCP server. It is the opt-in participant lever, so using it is Tomás's choice.
- `/p/<key>/mcp` is the per-participant bot MCP endpoint. The cloud agent reaches his bot here, and the traffic is relayed over the WebSocket that the bot opened outbound to the event server.

The first gives access to the wiki, and the second leads to the bot on his own machine.